A developer at an online learning platform is replacing a manual routine. Each term, someone clicks through settings to update which course repositories Claude can use in each team's Slack channels. He wants one script to cover every team.

Much of this suits the Claude Tag API, a beta available to Claude Enterprise organizations only. Each Claude Tag Bundle gives Claude GitHub access wherever it is attached in Slack. With an Enterprise Admin API key that has the `write:claude_tag` scope, his Python script can call `client.beta.organization.claude_tag.bundles.repositories.update` with a Bundle's `capp_` ID.

Full coverage isn't guaranteed, because some Bundles can't be changed through the API. Those Bundles change only in claude.ai, so someone edits them there. His runbook should keep a manual step in claude.ai for any such Bundle.